**One repository, several maturity stages, in MCP extensions**

Related Model Context Protocol (MCP) extensions can share a home even when one is in Beta and its neighbor is Stable. An implementer therefore cannot read maturity from what the repository is called, and a stage change triggers no rename of it. The directory holding each specification shows the stage instead. SEP-3392, created 2026-09-25, sets this arrangement for official extensions, and the shared home follows the naming pattern `ext-<area>`.